# How to poll for new Safety Cases with the Python SDK

A Safety Case is something Anthropic sends your organization for review. It lists flagged messages, and your team has 7 calendar days to notice it, investigate, and respond. The Safety Cases API, a beta part of the Compliance API, lets a scheduled job check for new ones regularly so that your team can respond promptly. It's in beta on the Claude API, Claude Platform on AWS, and Claude Models on Google Cloud (Anthropic managed). The sample below uses Claude API credentials: a Console Admin API key stored in `ANTHROPIC_ADMIN_KEY`.

1. **Start without a time filter.** Omit `updated_at[gte]` the first time the job runs.
2. **Save a checkpoint.** Record the largest `updated_at` among the Safety Cases you read.
3. **Resume from the checkpoint.** Pass it as `updated_at[gte]` next time, which is `updated_at_gte` in Python. The results are the Safety Cases that opened, closed, or got a Safety Notice (a message from Anthropic) since that time.

```python
import os
import anthropic

client = anthropic.Anthropic(api_key=os.environ["ANTHROPIC_ADMIN_KEY"])

cases = client.beta.compliance.review.cases.list(
    updated_at_gte="2026-11-23T18:15:34Z",
    order_by="updated_at",
    order="asc",
    limit=100,
)

for case in cases:
    print(case.id, case.status.type, case.updated_at)
```

4. **Let the loop finish.** Iterating over `cases` fetches further pages automatically, so `limit=100` is a page size and doesn't cap the total. A job that calls the HTTP endpoint directly pages by hand: each response has `data` and `next_page`, and the job sends `next_page` back as `page` until it's `null`. A short or empty page can still have `next_page` set.
5. **Write results by `id`.** Expect repeats. The API includes Safety Cases slightly older than your checkpoint, and a Safety Case comes back when it closes or gets a Safety Notice. Replace your stored copy instead of adding a second record.